The stored operation record, defined in `hours-ladder.md` under "The operation record", holds the rung, path, setup and run per operation as priced. The `quote-build` skill of Anthropic's Claude for Manufacturing plugin re-derives quote revisions from it: a quantity change re-amortizes setup from the record, and a price counter re-prices from it. A price counter never reopens CAD and never re-runs the hours step, because nothing about the part changed.